# Worked Example: A Datetime Agent Built on Claude

This example comes from Claude Academy's course on Claude with Google Cloud's Vertex AI. An agent is a setup in which Claude receives a goal and a set of tools and decides how to use them. This one has three tools.

| Tool | What it does |
|---|---|
| `get_current_datetime` | Returns the current date and time |
| `add_duration_to_datetime` | Adds time to a given date |
| `set_reminder` | Creates a reminder for a specific time |

**"What's the time?"** Claude calls `get_current_datetime` and needs nothing else.

**"What day of the week is it in 11 days?"** Claude chains two calls: `get_current_datetime` first, followed by `add_duration_to_datetime`.

**"Set a reminder to go to the gym next Wednesday."** All three tools run in sequence: `get_current_datetime`, then `add_duration_to_datetime`, and finally `set_reminder`.

**A reminder for March 21, 2030 at 8AM.** The request already states the time, so Claude calls only `set_reminder`.

**"When does my 90-day warranty expire?"** The start date is missing. In the course's example, Claude recognizes that it needs more information and asks the user when they obtained the warranty. It then uses that answer with `add_duration_to_datetime` to calculate the expiration date.

Five different requests are handled by the same three tools, each of which is simple on its own. The variety comes from Claude's ability to combine them, sometimes in unexpected ways, and that ability is the source of an agent's power.